Poisoned fixtures, as the commerce-evals skill defines them (commerce-builder Claude Code plugin, anthropics/commerce-agents), are listings, reviews, and messages that carry instructions. They live in eval-only fixtures, which the eval runner merges into the backend for the run. Each appears under a third-party brand or seller, and none of their ids shows up in demo data, seeds, or captures.